A payroll supervisor at a warehouse company learns that some forklift drivers were underpaid for their extra hours. She multiplies each driver's hourly wage by the overtime hours and asks whether that total is what the company owes.

The wage-hour-qa skill, part of the employment-legal plugin in Anthropic's claude-for-legal repository, tells Claude not to answer from bare hourly wage × overtime hours. The skill says that shortcut commits the two most common errors it exists to catch. Its Step 2a supplies a scaffold instead, used for back-pay computations, unpaid-overtime computations, and any question that turns on the "regular rate" under the FLSA, the federal overtime law. The scaffold builds the regular rate from more than the hourly wage, and it settles whether the multiplier is 0.5× or 1.5× before any figure is computed.